Four features separate EU trademark confusion analysis from the US tests. The earlier mark's distinctiveness counts for more, "likelihood of association" extends the inquiry past confusion about source, translations into EU languages are considered as standard, and sound similarity weighs more heavily. Behind these sits a holistic assessment of every relevant factor from the average consumer's viewpoint, known as global appreciation under Art. 8(1)(b) EUTMR. The comparison is drawn by `/ip-legal:clearance`, a first-pass trademark skill in Anthropic's claude-for-legal repository.